**In a Code session, Claude deleted a file through the built-in Microsoft 365 connector without prompting me. Wasn't every write supposed to ask?**

Not in every permission mode. Claude Desktop v20.12914.0 (2026-12-31) changed the built-in Microsoft 365 connector for third-party (3P) deployments. In Code, most tools that write, such as those that share or delete files, don't ask in Bypass permissions mode. They also don't ask in Auto mode if Claude's safety check passes. Sending mail, Teams posts, and calendar changes still ask.

If your organization wants the prompts back for sharing, deleting, or other writes, an administrator can set those tools to `ask` in `toolPolicy`.